**Added the bash tool, and its calls never run**

My Python agent handled Claude's desktop actions fine with `computer_toolset_20260801`. After I put the bash tool in the same `tools` array, Claude requests it and my code does nothing. The loop starts with:

```python
if block.type != "tool_use" or block.toolset_name != "computer":
    continue
```

**Answer:** That condition is the cause. It passes only calls from the computer toolset and ignores every other `tool_use` block, which is fine while computer use is the only thing declared. Once you add bash, the text editor tool or custom tools, write routing that sends their calls to their own handlers.

Keep checking `toolset_name` for the desktop branch. If you also declare the browser use tool, both toolsets have members with the same name, such as `screenshot` or `key`, and `toolset_name` distinguishes them.